**Lowering classifier spending in Claude Approvals**

When spending on a custom classifier is too high in Claude Approvals (public beta on Team and Enterprise plans), match the problem to one of four remedies. Too many runs calls for starting fewer of them, by merging definition and prompt edits in one pull request. A costly model calls for a lower-cost `model` in `def.yml`. A monthly ceiling comes from a spend limit at **Organization settings > Usage**. A ceiling on a single run comes from the `budget` key, which stops a run on estimated spend, so the bill can be higher.